A fitness app sends quick workout-logging messages to Claude Haiku 5.5 and long training-plan requests to Claude Opus 5. Both paths give Claude functions to call, and the developer assumes she needs a different fixed overhead in her cost model for each.

One pair of numbers covers both. The Claude API automatically adds a system prompt that enables tool use whenever a request uses `tools`, and Claude Opus 5 and Claude Haiku 5.5 have identical counts for it: 286 tokens when `tool_choice` is `auto` or `none`, and 406 tokens when it is `any` or `tool`. These counts assume at least one tool.

What differs in her app is the setting. Workout logging requires a tool call through `any` or `tool`, so it adds 406 tokens. Plan writing stays on the default `auto`, where Claude decides whether to call, and adds 286.